Picture a router that shifts one conversation among three models. Starting on `claude-fable-5` and moving to `claude-fable-5-2` preserves the reasoning built so far. Returning to `claude-fable-5` does not preserve what Claude Fable 5.2 reasoned, and neither does a hop to `claude-opus-5-5`, whether the router or a fallback triggers it. The difference comes down to thinking blocks: Claude Fable 5.2 understands those from Claude Fable 5, while Claude Fable 5 and Claude Opus 5.5 can't read those from Claude Fable 5.2.